**Normalization belongs after the Claude API response**

Normalized coordinates place a point on a fixed scale, such as 0 to 1000, instead of in pixels. Claude models on both image tiers (Claude 4.7 and later, and all other models) do poorly when asked to produce them. The prompt should request absolute pixel coordinates, which are positions on the image Claude processes after any resize, measured from the top left. The application then converts those pixel values to whatever scale it needs in its own code.